# Code review: a Python summarizer for artifact activities

This function summarizes activities returned by the Compliance API endpoint GET `/v1/compliance/activities`.

```python
def summarize(a):
    if a["type"] == "claude_artifact_published":
        return a["title"], a["actor_outside_organization"]
    if a["type"] == "claude_artifact_sharing_updated":
        return {
            "readers": a.get("new_user_count"),
            "agent_grant_changed": bool(a.get("read_agent_ids")),
            "groups": a.get("read_group_ids", []) + a.get("write_group_ids", []),
        }
```

**Title.** The `title` field is deprecated and no longer populated. Switching to `description` won't help, because the gallery-card description is intentionally omitted from the feed.

**Outside publisher.** `actor_outside_organization` is true when the publisher belongs to a different organization than the artifact's owner, such as an email invitee who accepted editor access. Older events lack the field, so indexing raises `KeyError`. Absence means false: use `bool(a.get("actor_outside_organization"))`.

**Reader count.** `new_user_count` is the size of the explicit read allowlist and is meaningful only when `new_mode` is `users`. The same rule ties `new_write_user_count` to `new_write_mode`, and each `previous_` count to its `previous_` mode.

**Agents.** `read_agent_ids` lists Claude agents (`cagt_…`) whose channel holds view access. It reflects standing grants and is filled on every sharing update of an artifact shared with agents, so compare it with the previous list.

**Groups.** Edit access implies view access, so each `write_group_ids` entry (`rbac_group_…`, an admin-managed group) is already in `read_group_ids`. Concatenating them duplicates entries.

```python
readers = a.get("new_user_count") if a.get("new_mode") == "users" else None
agent_view_changed = set(a.get("read_agent_ids", [])) != set(a.get("previous_read_agent_ids", []))
groups_with_view = a.get("read_group_ids", [])
```